**Q: Just checking before I fork it: the Managed Agents road trip planner has only four API routes on the server?**

Yes, four. In the road trip planner quickstart (`managed-agents/roadtrip-planner` in anthropics/claude-quickstarts) they are:

- `/api/session` creates or resumes the session tied to the browser's cookie and returns its event log.
- `/api/stream` proxies the session's server-sent events (SSE) tail, keeping the API key on the server.
- `/api/chat` sends one `user.message`.
- `/api/interrupt` sends `user.interrupt`, which is what the stop button triggers.

The app requires `@anthropic-ai/sdk` version 1.0.0 or later. It has no user accounts, so put real authentication in front of all four routes before exposing it beyond your machine.